The platform lead at a game studio has forty engineers who use Claude Code in the terminal. The studio has moved from Claude Enterprise to Claude Desktop on 3P with a cloud provider handling inference, and she wants terminal use held to that provider now that the overlap period is over.

Two cleanup steps apply to Claude Code CLI users during the wind-down of Claude Enterprise. She narrows `allowedProviders`, which was deployed in Claude Code managed settings during setup, to the new provider. She also retires the server-managed settings that the CLI users depended on before. One group of machines is an exception to the first step: on computers where users stay signed in to claude.ai in Claude Desktop, she doesn't narrow `allowedProviders`.